**Choosing what a Claude Code summary keeps**

Suppose you have been fixing an authentication bug in Claude Code and are about to start a lengthy new task. Should the context window fill partway through, automatic compaction will summarize the history according to its own guess about what matters. To decide that yourself, compact first and say what to preserve. The way to do it is to add instructions after the `/compact` command:

```
/compact focus on the auth bug fix
```

The resulting summary reflects your choice.